Tomás, a technical writer at a logistics startup, learns about new endpoints only when integrators write in asking how they work. He wants explanations produced on request and also as soon as new public code appears.

For a Claude Code plugin, the plugin-dev agent triggering guide in anthropics/claude-plugins-official offers a documentation agent template for writing or improving documentation for code, especially APIs. It names one explicit trigger, a direct ask, and one proactive trigger, which fires without an ask after the assistant adds API surface. Tomás copies its body section into the agent file:

```markdown
## When to invoke

- **Explicit doc request.** The user asks for documentation for a specific surface (function, endpoint, module).
- **Proactive docs for new API surface.** The assistant has just added new API endpoints or public functions without docstrings.
```